Auto-review is a Claude Science feature, off by default, that has Claude check its work when it finishes an analysis in which it ran code. The review compares Claude's answer, figures, and files with the code and output behind them. Claude then tries to fix serious mistakes, which can mean running code again. Each review, and any fix that follows, counts toward usage, so auto-review draws down usage faster, including usage credits.